**Recording a Zoom meeting as a non-host on Windows**

A participant who isn't the host has to obtain permission before making a local recording with the Zoom Meeting SDK on Windows. The Zoom plugin's local-recording guide, in Anthropic's knowledge-work-plugins repository, lists this host versus participant difference among its common pitfalls. Its error-handling example reacts to an `SDKERR_NO_PERMISSION` result from `StartRecording()` by asking for the privilege through the recording controller, stored in `g_recordController`. The method used is `RequestLocalRecordingPrivilege()`:

```cpp
g_recordController->RequestLocalRecordingPrivilege();
```